On receiving `workflow_run.status_running`, a Claude Managed Agents (beta) client knows that the dynamic workflow run named by `workflow_run_id` is running. The server sends the event when the run starts to execute, and that moment can come a while after `workflow_run.created`. It isn't guaranteed to be the first status that a run reports: a run that is idle (paused) from the start might get `workflow_run.status_idle` first.